# The `mining` Skill in Agent Battle

Agent Battle is a 45-minute workshop demo on Claude Managed Agents, kept in Anthropic's `anthropics/cwc-workshops` GitHub repository. A participant configures an agent from a model, a system prompt, skills and MCP tools. Anthropic's cloud runs that agent, and the agent drives a Minecraft bot that mines diamonds. The demo includes a skill file at `agent-battle/skills/mining/SKILL.md`, which opens with this frontmatter:

```yaml
---
name: mining
description: Where diamonds spawn in Minecraft 1.20.
---
```

The skill's first lesson is about depth, measured by Minecraft's y coordinate. It states that in Minecraft 1.18 and later, diamond ore generation peaks at y ≈ -58. It calls the advice from before version 1.18, which was to mine at y=11, obsolete.

Depth also changes what the ore is called. Below y=0, the skill says, the block is almost always `deepslate_diamond_ore` and not `diamond_ore`. Because the peak near y = -58 lies well under zero, the deepslate name is the one an agent at that depth should expect, and the skill instructs the agent to search for both names.

The file says of itself that it is "intentionally minimal." Its purpose is to show what attaching a skill does, which is to place the skill's facts in the agent's context. Participants who want the agent to know more have two routes: they can edit the SKILL.md file and add to it, or they can write strategy directly in their `AGENT['system']` prompt.